Every team at a software company is waiting longer than usual for changes to merge, and a developer-productivity engineer is tempted to start adjusting the queue's settings. She also notices that jobs are waiting longer for a machine to run on.

The On-Call Kit's fictional example merge-queue reference, in Anthropic's anthropics/oncall-kit repository, covers this pairing in its correlation table. Wait time elevated across the board, together with elevated runner queue age, usually means the problem is capacity and not the merge queue.

The prescribed response is to route the issue to runner-infra and load that triage reference, `runner-infra.md`. The row adds a direct warning: "don't tune the queue". Its provenance is "seen 2×: INC-109, INC-121", fictional incidents from the kit's webshop-CI example. Following it, she leaves the queue settings alone and investigates the runners.